With an Enterprise Admin API key in `ANTHROPIC_API_KEY`, a Python script can list connected Slack workspaces or set up a channel for Claude Tag, Claude's teammate role in Slack. Setting up is a change, so the key needs `write:claude_tag` as well as `read:claude_tag`, and an already set-up channel has the sent settings replaced.

```python
import anthropic

client = anthropic.Anthropic()

channel = client.beta.organization.claude_tag.slack_channels.create(
    slack={"workspace_id": "T01ABCD2EFG", "channel_id": "C05HJKL6MNP"},
    settings={"instructions": "Answer in the language of the question."},
)
```

Listing uses `slack_workspaces.list()`. Both methods hang off `client.beta.organization.claude_tag`, the Python SDK path to the Claude Tag API (beta, Claude Enterprise only).